**I know the problem I need to solve but not the name of the Claude feature that solves it. How do I find it?**

*Searching doesn't help much when I don't know what to type.*

Start from the Features Overview page, which lists the features of Claude Platform and says what each one is for:

`https://platform.claude.com/docs/en/build-with-claude/overview.md`

Read the purposes and match them against your need, and you will come away with a feature name to search for. The page also tells you where each feature is available, so check that before committing to a candidate. If you then want to know whether the feature was recently added or changed, the dated entries are on a different page, Release Notes, at `https://platform.claude.com/docs/en/release-notes/overview.md`.